Whether a CMEK external key config is in use depends on whether any workspace encrypts its data with it. Deleted workspaces are ignored in that check, but archived ones are counted alongside live ones, since their data stays encrypted under the config. A config with no such workspace plays no part in the encryption path, so it is inert and can be deleted. The Anthropic Terraform provider reports this state as `attached` or `unattached` in the read-only `attachment` attribute of `anthropic_external_key`.